The bill keeps climbing for a tabletop role-playing publisher whose lore assistant works through forty sourcebooks each time a player asks about a kingdom or a spell. The questions repeat, and the books rarely change. The knowledge wiki quickstart for Claude Managed Agents (beta) addresses this shape of workload. It distills a document corpus once into a knowledge wiki, then answers repeated questions from that wiki at a fraction of the cost. The fit comes from the ratio: the distillation happens one time, while the questions arrive again and again. The publisher's developer can start from `managed-agents/knowledge-wiki` in the `anthropics/claude-quickstarts` GitHub repository, treat the sourcebooks as the corpus to distill, and have players' questions answered from the resulting wiki.